Purge protection can't be switched off once enabled, and an Azure Key Vault needs it on before it gets a key for Claude's customer-managed encryption keys (CMEK). The vault must use RBAC authorization as well. You also need to note down the vault URI and the tenant ID. These four values live in the properties `enablePurgeProtection` (must be `true`; `false` or `null` means enabling it first), `enableRbacAuthorization` (must be `true`), `vaultUri` and `tenantId`. Read them in the Azure CLI or Cloud Shell with `az keyvault show`:

```bash
az keyvault show --name <your-vault-name> \
  --query "{purge:properties.enablePurgeProtection, rbac:properties.enableRbacAuthorization, uri:properties.vaultUri, tenantId:properties.tenantId}"
```